**Pull request approval is our only control on Agent Skills. A colleague mentioned tampering between review and deploy. What else should we add?**

Add two integrity measures. First, compute a checksum of each Skill once it has been reviewed, and verify that checksum at deployment time. A checksum is a value calculated from file contents, so a mismatch shows that the files being deployed differ from the files that were reviewed.

Second, use signed commits in the repository that holds your Skills. Signing ensures provenance, meaning the origin of each change can be established. A mismatch caused by an intentional edit still needs attention, since every update to an Agent Skill should be treated as a new deployment requiring full security review.